Priya maintains a scheduling assistant that connects to Model Context Protocol (MCP) servers run by many different clinics' software vendors. For each vendor she pastes a login server address and its endpoints into a config file, and the file breaks whenever a vendor moves something.

The MCP specification, version 2026-07-28, addresses this with authorization server discovery. It has two halves. First, an MCP server advertises the authorization servers associated with it, meaning the servers that handle authorization for it. Second, the MCP client follows a defined discovery process to determine that authorization server's endpoints and the capabilities it supports.

For Priya, the client should learn the authorization server's location from the MCP server's OAuth 2.0 Protected Resource Metadata (RFC 9728), then fetch that authorization server's own metadata from well-known URLs. The endpoints and capabilities come from discovery instead of her hand-kept file.